**Q: I assumed I could add an allow entry in my own Bundle for any host, even one our organization blocks elsewhere. Why was it refused?**

The Claude Tag API, in beta for Claude Enterprise organizations only, refuses to allow a host in a domain entry when your organization blocks that host with an entry that the API can't change. A read-only entry is one example, and an entry in a Bundle that the API can't change is another. The request fails with `credential_host_restricted` and status `400`, even though no credential is involved.

If you can do without the host, drop it from the request and send it again. Otherwise, change the block entry in claude.ai. When the block entry isn't listed there, ask your Anthropic account team.